**Questions and answers on `agent_toolset_20260401` in the Ruby SDK**

*Where does the toolset go?*
In Claude Managed Agents, tools are set on the agent object, alongside the model and the system prompt. The agent toolset is one entry in the `tools:` array of `client.beta.agents.create`, and its type is `agent_toolset_20260401`.

```ruby
require "anthropic"
client = Anthropic::Client.new

agent = client.beta.agents.create(
  name: "Coding Assistant",
  model: :"claude-opus-5-6",
  system_: "You are a helpful coding assistant.",
  tools: [
    {
      type: "agent_toolset_20260401",
      default_config: {permission_policy: {type: "auto"}},
      configs: [
        {name: "web_fetch", enabled: false},
        {name: "web_search", enabled: false}
      ]
    }
  ]
)
```

The call returns a reusable agent with an `id` and a `version`. Ruby spells the prompt keyword `system_:` and passes the model here as a Symbol.

*How do `default_config` and `configs` differ?*
`default_config` carries default settings such as the permission policy. `configs` is an array whose items each name one tool and hold that tool's own settings.

*My agent is a general helper. Should it have web access in case it needs it?*
No. `web_fetch` and `web_search` stay off for general-purpose and open-ended jobs. Set `enabled: true` only when the job as described needs the web, and tell the user how to switch it on otherwise.

*Can one web tool be on while the other is off?*
Yes. Each has its own `configs` entry and its own `enabled` flag.

*Does `auto` mean that calls never wait for me?*
It does not. With `permission_policy: {type: "auto"}`, a tool call can pause until you approve or refuse it, and the loop that reads the session's event stream has to give the answer.

*What should that loop say overnight, with no one present?*
It should answer `deny`. Replying `allow` to every paused call is never the right handling.